"Use British spelling from here on" is what an editor tells a stock-photo captioning tool midway through a large batch. The app's workaround is to store such preferences and paste them at the top of each new request, and the pasted block keeps growing.

Claude Managed Agents has an event for instructions that should last. A `system.message` appends system-level context, and its content applies to the accompanying turn and all turns after it, so one send is enough. It is intended for a different persona, revised constraints, or context fetched at runtime.

```python
client.beta.sessions.events.send(
    session.id,
    events=[
        {
            "type": "system.message",
            "content": [
                {"type": "text", "text": "Write all captions in British spelling."},
            ],
        },
    ],
)
```

This Python call leaves the agent's top-level `system` prompt unchanged. A one-off request about a single photo fits `user.message` better. The agent's primary model has to support the event; Claude Haiku 5.5 does, and Claude Sonnet 5 doesn't.